**"Operation not permitted" on chat.db when checking the iMessage plugin. Cause?**

Full Disk Access hasn't been granted. The `/imessage:configure` skill in the Claude Code iMessage plugin tests for that macOS permission by listing the Messages database:

```sh
ls ~/Library/Messages/chat.db
```

A failure with "Operation not permitted" means the permission is missing, and the plugin's server can't read `chat.db` without it.

To fix it, open System Settings → Privacy & Security → Full Disk Access and grant access to your terminal. If you run Claude Code inside an IDE, grant it to the IDE instead, because the permission belongs to the app where Claude Code runs.